An application that saves Claude API conversation history has to decide what to keep from each response. While Claude is working through tool calls and results, the reasoning portion is mandatory: the thinking blocks have to go back with the next request. Outside a tool loop, returning them is optional but advised, since some models retain thinking blocks from earlier turns and draw on the reasoning in them.